**DrugBank for Claude: What the Plugin Is**

DrugBank is a plugin in the Claude marketplace that connects Claude to Biopharma OS, DrugBank's intelligence product. Its listing sums it up as "decision-ready biopharma intelligence for drug, target, and pipeline evaluation," and presents it as a way to make calls on drugs, targets and pipelines without leaving Claude.

*The data underneath.* DrugBank says that Biopharma OS rests on decades of continuous curation and that it joins scientific data and commercial data in a single, deeply connected knowledge graph. A knowledge graph stores things together with the links between them. DrugBank also claims that results are deterministic and that a user can trace each one back to where it came from.

*Starting from one target.* The first use that DrugBank names is target diligence. For a chosen target, the plugin shows every drug that hits it, along with that drug's action type and phase. It also shows safety liabilities, of which adverse effects and interactions are the examples given.

*Starting from a whole field.* A landscape analysis takes a disease area or a drug class as its unit. The plugin maps four kinds of things in that area: drugs, targets, trials and sponsors. The purpose of the map is to show where the area is crowded and where it is underexplored.

The two analyses differ mainly in scope. Target diligence begins with a single target and lists the drugs around it, while a landscape begins with an area and includes many targets, together with the trials under way and the sponsors behind them.